"Where did this number come from?" asks a new engineer at a music-streaming service, pointing at a constant in the gateway that queues Claude requests for playlist descriptions. Someone copied it from the Claude Console long ago, and nobody knows whether it is still right.

Hardcoded values drift when Anthropic adjusts an organization's limits. The Rate Limits API, part of the Admin API, removes the constant: the gateway reads the current limits when it starts and reads them again on a schedule. With an Admin API key in `ANTHROPIC_API_KEY`, a Python refresh function looks like this:

```python
import anthropic

client = anthropic.Anthropic()

def load_limits():
    return {
        entry.group.id: {limit.type: limit.value for limit in entry.limits}
        for entry in client.organization.rate_limits.list()
    }
```

The gateway calls `load_limits()` at startup and from a timer. Each key is a rate limit group's `group.id`, which never changes.